A designer working on onboarding screens argues that fewer menus and clearer buttons will stop beginners from quitting. Hostinger found otherwise. Dainius Kavoliunas, Head of Product for Hostinger Horizons and the person who led the project, said: "The steep learning curve of traditional web builders was frustrating for these less-technical users, and this technical friction was driving substantial early-stage user churn." Churn here means new users leaving before they finish or launch a site. According to Anthropic's case study, simply making Hostinger's existing platform easier to use wasn't enough. The users who were leaving wanted to describe their vision in natural language and have the site or app come to life instantly. That demand led Hostinger to look for an AI that could act as a creative partner, and to build Hostinger Horizons with Claude.